Two colleagues were discussing the report Claude Code can write about a person's working patterns. One uses Claude Code through Amazon Bedrock and assumed the report was only for subscribers. The other has a Pro plan and assumed it was free to run.

Both were mistaken. The `/insights` command in Claude Code runs on any plan and with any provider, so the Bedrock user can type it at the prompt like anyone else. The analysis goes through the same provider and account that handle regular sessions, which for him means Bedrock. It also consumes tokens, and those tokens count against the person's plan or API usage. The Pro subscriber's run therefore counts toward her plan, which is worth remembering if she is close to her limit when she types `/insights`.